A consultant writing a thin HTTP wrapper for a client's admin tasks has reached the function that takes a service account out of a workspace. She wants to know which headers her wrapper should expose and whether callers must supply them.

For Remove Workspace From Service Account in the Claude API's beta organization API (`DELETE /v1/organizations/service_accounts/{service_account_id}/workspaces/{workspace_id}`), two headers are listed and both are optional. `anthropic-version` is a string, and `anthropic-beta` is an array of AnthropicBeta values. Her wrapper can treat each as an optional argument. A version header looks like this in curl:

```bash
-H 'anthropic-version: 2026-10-21'
```

Authentication is a separate matter and is required. The call needs an OAuth access token with the `org:admin` scope, from `ant auth login --scope org:admin` or a workload identity federation rule. Admin API keys are not accepted.